**Who runs Anthropic's bash and memory tools?**

*Since Anthropic provides the bash and memory tools, I figured they execute on Anthropic's side. Correct?*

They don't. In the Claude API, five tools belong to a group called Anthropic-schema client tools: memory, bash, text editor, computer use and browser use. What Anthropic supplies for these is the schema, which it publishes and trains Claude on. Execution stays with you. When Claude sends a `tool_use` block for one of them, your application performs the operation and replies with a `tool_result` block, just as it would for a tool you defined yourself. The tools that Anthropic does run are server tools, such as web search and code execution.